**Value forms for `filter[]` dimensions**

In `filter[]` on `GET /v1/organizations/analytics/plugins` (Claude API, beta), each dimension expects its own kind of value. `plugin_name` matches regardless of letter case. `user_id` takes a tagged user id of the form `user_...`, as emitted in responses. `rbac_group_id` accepts either the tagged `rbac_group_...` id, which responses and the spend-limits API emit, or a bare group UUID. A group filter matches users who held that group at any point during each covered UTC day.

```
filter[]=user_id:user_...
```